A greenhouse-control agent on Claude Opus 5.6 gets the same short hint after each round of sensor reads. This round, the app also has news to pass on: a valve controller went offline. Must the two be merged into one string?

They can stay separate. In the Claude Messages API, several turn-scoped system messages (those with `clear_at: "next_user_message"`) can follow the last user message, and all of them render, in order:

```json
[
  { "role": "user", "content": [{ "type": "tool_result", "tool_use_id": "toolu_02", "content": "..." }] },
  { "role": "system", "clear_at": "next_user_message", "content": "Request independent sensor reads in one turn." },
  { "role": "system", "clear_at": "next_user_message", "content": "Valve controller 3 is offline." }
]
```

The model receives the standing hint first, then the notice. Both clear when a later user message appears. The beta needs the `mid-conversation-system-clear-at-2026-08-21` header, on the models and platforms that support mid-conversation system messages.